The Macs at a manufacturing plant reach the internet only through a proxy. The plant's Mac administrator is moving Claude Desktop to the Enterprise Admin Console, and the step about removing the managed profile makes her hesitate, because that profile holds the proxy settings.

She doesn't have to remove everything. The migration calls for removing the Claude Desktop configuration profile or registry policy, but devices that need a network proxy keep the network proxy keys. An administrator can also keep a managed profile that sets only app-behavior keys and `forceLoginOrgUUID`.

She trims the profile down to those keys and deletes the rest, including any bootstrap keys. Deleting matters: keys shouldn't be left empty. The other settings that the plant relies on belong in the console, because its configuration replaces the profile's.